Prompting Claude to write a handoff once the context passes a token threshold, checking CLAUDE.md and skill files against size budgets, and adding a measured git and handoff board when a session starts are the three tasks of one Claude marketplace plugin. A handoff here means a document from which a new Claude Code session can pick up the current work. The plugin that does these things, according to its listing, is called Long Session, found at claude.com/marketplace/plugins/long-session.